Stopping at the first empty page is a bug when paging by hand through a member-owned plugin's shares. In the Claude Enterprise Plugins API, a `data` array containing no `plugin_share` objects settles the matter only when `next_page` is `null` beside it. Python code can skip that check, because a loop over the Python SDK's `client.organization.plugins.shares.list(plugin_id)` requests further pages automatically.

```python
client = anthropic.Anthropic()

plugin_id = "plugin_01Mr2wP7sU3aJ8vX5cY6nS9t"

all_shares = [
    share for share in client.organization.plugins.shares.list(plugin_id)
]
print(len(all_shares))
```